A patent-landscape tool leaves unfinished research turns in a queue until the weekly cleanup, then resends them as ordinary live calls. That habit needs revisiting now that its bulk Claude requests have a beta option switched on.

The option is Resumable Messages, which are in beta, and the bulk jobs run on the Message Batches API. When a batch request enables Resumable Messages, a result of type `succeeded` can be a paused turn. A result with `stop_reason: "pause_turn"` is then continued in a later batch. The continuing request carries two things: the paused content and that result's resumption token.

Timing matters too. The resumption token can expire soon after the batch ends, so a weekly cleanup is risky. The tool should check for pauses once `processing_status` reaches `ended` and submit the follow-up batch promptly.